# Design note: where Claude Code keeps auto memory

Auto memory is the collection of notes that Claude saves for itself across Claude Code sessions. This note covers the default location, two ways to change it, and how long the files last.

**Default.** Local auto memory lives at `~/.claude/projects/<project>/memory/`. The `<project>` part comes from the git repository, which gives every worktree and subdirectory of one repo the same directory. The project root takes that role outside a git repo.

**One directory for several projects.** On Claude Code v2.1.234 or later, setting `CLAUDE_CODE_PROJECT_DIR_NAME` beside `CLAUDE_CONFIG_DIR` fixes the `<project>` name under `<config dir>/projects/`, whichever repository you launch in. Projects launched with that config directory then share their auto memory.

**A custom path.** The `autoMemoryDirectory` setting moves the storage:

```json
{
  "autoMemoryDirectory": "~/my-custom-memory-dir"
}
```

Its value has to be an absolute path or begin with `~/`. Claude Code reads it from every settings scope: user, project, local, policy, or `--settings`. Two conditions affect where you should place it:

* In a project's `.claude/settings.json` or `.claude/settings.local.json`, it is honored under the same workspace trust rule as hooks in settings files.
* While `permissions.blockReadsOutsideWorkingDirectories` is on, auto memory isn't loaded from a directory that a repository-supplied settings file chooses, no matter where that directory sits.

**Lifetime.** Old session transcripts are deleted after the `cleanupPeriodDays` retention period. Memory files in the memory directory are excluded from that sweep, so the `MEMORY.md` index and the topic files remain until you or Claude edits or deletes them.